**The reply tool in a two-way Claude Code channel**

The reply tool is a standard MCP tool that a Claude Code channel server exposes, and Claude calls it to send messages back out. A channel is an MCP server that pushes events into a Claude Code session, available in research preview. The tool belongs in two-way channels such as chat bridges. A one-way channel, such as an alert forwarder, only passes events in for Claude to act on.